`/review-commerce-agent` is a command in commerce-builder, the Claude Code plugin kept in the GitHub repository anthropics/commerce-agents. Its Step 4, titled "Convert a row", is where the user's existing shopping or merchant agent is changed. Steps 1 to 3 map the agent, write a decision record and produce a conversion table that compares the agent with the reference row by row, and a review alone ends there. Step 4 then converts the rows of that table that the user picked.